If the customer you are registering with Anthropic uses your Claude-powered product, you don't have to state a profile type to get the one that matches. Leave `access_type` out of the Claude API request `POST /v1/user_profiles`, as even an empty body does:

```json
{}
```

The resulting record, which attributes that end customer's requests once you send its ID on them, is an `application` user profile.